Allowing `claude.ai` through an enterprise firewall is not sufficient for Claude Desktop or for claude.ai in a browser. Both apps also pull their application code and user content from Anthropic CDN hosts, including `assets-proxy.anthropic.com` and the `*.claudeusercontent.com` origins. A network that lets `claude.ai` through while blocking those CDN hosts can leave Claude Desktop and claude.ai unable to load.